**A verified bucket can still report failed checks**

Verification of a customer-owned bucket for Claude on Google Cloud's Agent Platform continues daily after the bucket first passes. A region that applies your bucket can therefore list problems in `failed_checks`, taken from the most recently reported daily run, while a clean run leaves the array empty. In the beta Google-managed project data controls of the Claude API, this verified-and-applied state carries a `validated_at` field and has the storage status type `active`.